Opening Claude Code in the Claude mobile app, or sending its traffic through a gateway or a third-party cloud provider, places that usage outside Anthropic's Business Associate Agreement (BAA) when the organization relies on the HIPAA configuration. An organization that wants to check which services are eligible can review the full list of Eligible Services, which appears in Anthropic's HIPAA Implementation Guide.